**`MCP_CATALOG_PATH`**

`MCP_CATALOG_PATH` is an environment variable that names the default catalog, the file of named servers, for the MCP Inspector CLI client. It takes effect only when a run has no ad-hoc target (a server given directly on the command line) and no `--config` file. A shell that exports the variable can therefore still run one-off ad-hoc or `--config` invocations, such as this one:

```bash
mcp-inspector --cli --config ./mcp.json --server myserver --method tools/list
```